A tester at an electronics retailer notices that the help page shows two different codes, one from the backend's session placeholder and one that appears later. She asks which code a shopper should read out to the support representative.

The get-started guide for the Zoom Cobrowse SDK, in the Zoom plugin for Claude, settles this under the heading "Critical PIN Rule." The PIN that agents should use comes from the customer SDK event `pincode_updated`. The guide warns: "Do not show or rely on provisional PIN values from backend/session placeholders."

The fix has three parts. The developers take the PIN from the `pincode_updated` event on the customer side, where the SDK is integrated into the website. They display one explicit value in the interface, labeled for example **Support PIN**. They pass only that value to the agent flow, and the placeholder code comes off the page.